**Troubleshooting: `Workspace limit reached` on Claude Platform**

**Symptom.** Creating a workspace (a separate space for API keys, members and limits inside a Claude Platform organization) returns a `400` error with the message `Workspace limit reached`.

**Cause.** An organization can have up to 1,000 workspaces by default, and this one is at the cap.

**What is left out of the count.** Archived workspaces and the default workspace do not count toward the 1,000. An organization with 1,000 counted workspaces can therefore hold the default workspace and archived ones in addition.

**A fix that will not work.** The default workspace cannot be archived, deleted or renamed, and since it is not counted, removing it would free nothing anyway. It stays in every organization, and the Usage and Cost Analytics API reports its usage and costs under its own ID.

**Fixes that will work.**
1. Archive workspaces that are no longer needed, which takes them out of the count.
2. If the organization needs more than 1,000 active workspaces, contact the account team.

**Preventing a repeat.** Settle the structure before creating more workspaces, weighing billing, access control and usage tracking. Three common schemes are:

* By environment: development, staging and production.
* By team or department, which supports cost allocation and access control.
* By project or product, which keeps each one's usage and costs separate.

Clear names also make the cleanup in step 1 easier. A name such as "Production - Customer Chatbot" or "Dev - Internal Tools" states what the workspace is for, so a reviewer can tell which ones still serve a purpose.